TextToQuant is a plugin listed in the Claude marketplace. It takes a trading strategy written in plain English and backtests it, which means running the strategy's rules against real market data to see how they perform. The result comes back as a graded report. According to the plugin's listing, each report can carry honesty flags, warnings that mark weaknesses in the test so that a result is never over-trusted.